**Q: I pay for Claude Pro and want to build a small app on the Claude API. Does my subscription come with any API credit?**

Pro doesn't include any. Monthly API credits for the Claude Platform come with Max, Ultra, and Team plans, and discounted Team plans count too. Free, Pro, and Enterprise plans aren't eligible. On the plans that have them, the credits are meant for the kind of project you describe: building Claude into your own apps and agents with the Claude API. If you want a plan that includes these credits, Max, Ultra, and Team are the ones to look at.